**Intake rules for requests to link a cloud account to Anthropic**

Our platform team handles every internal request to link an AWS account, Google Cloud project or Azure subscription to an Anthropic organization through Anthropic's Verification Portal. Whoever picks up a request applies these rules before opening the portal. ZDR stands for zero data retention.

1. **The account already has ZDR or a data retention exemption.** Hold the request and contact the Anthropic account team.
2. **The requesting product offers ZDR to its end customers.** Hold the request and contact the account team. The plan for separating eligible traffic has to come first, and no cloud account gets linked before that planning is done.
3. **A different Anthropic organization of ours uses the account.** Hold the request and contact the account team. This rule is easy to miss, because the other organization may be one that nobody thinks of as separate. Two examples are the organization behind Claude Models on Google Cloud (Anthropic managed) and the organization behind Claude Platform on AWS.
4. **The account is an AWS GovCloud (US) account, or the standard account associated with one.** Hold the request and contact the account team.

Requests that clear all four rules get two readiness checks:

- Does the account carry both internal use and customer use? If so, return the request. Those two uses belong in separate cloud accounts.
- Is it an Azure subscription? Confirm that a Claude model is already deployed in Microsoft Foundry in that subscription.

Record the answer to each rule on the request, so that the person who signs in to the portal can see that all six points were considered.